Writing unit tests without a network connection, a QA engineer named Lucía needs a believable fake reply for the moment her team's app sends a PDF to Anthropic. Her first mock guessed at the values, and she would like realistic ones.

The call she is faking is Upload File, `POST /v1/files`, among the Claude API's beta Files methods. It returns a `BetaFileMetadata` object describing the stored file. In Anthropic's example 200 response, the uploaded file is `document.pdf`, and it carries these values:

```json
{
  "filename": "document.pdf",
  "mime_type": "application/pdf",
  "downloadable": false,
  "scope": {
    "id": "id",
    "type": "session"
  }
}
```

The snippet shows only part of that response. The PDF has the `mime_type` `application/pdf`, `downloadable` is `false`, and the nested `scope` has the `type` `"session"`. Lucía copies them into her fixture as one example of an upload result.